An ✘ beside a server in Claude Code's `/mcp` list, with an HTTP status such as 401 in the failure detail, is how bad credentials show up; a working connection has a checkmark on its row instead. This can follow an apparently successful setup, because a wrong or placeholder token raises no objection when the MCP server is first added. The command responsible, `claude mcp add`, stores the configuration and does not check the credentials in it.